An online candle seller on Xero takes card payments through two processors and asks whether her payouts have to be added to the books at month end. Often they are already there. Xero customers commonly receive Square, Stripe and PayPal payouts through a bank feed, so each payout sits in the ledger as a bank line. The open question is whether that line has been matched, not whether it exists.

Step 3 of the month-end-prep skill in Anthropic's Small Business plugin looks among the unreconciled bank transactions for lines whose payee or reference names a processor: Square, Stripe, PayPal or Shopify Payments. Claude lists them per processor as the action items, in a form like "Stripe: 4 payouts, AUD 3,180, unreconciled."